Pieces like `{"across": ["` keep landing in a crossword maker's stream handler, and its author wonders which piece holds the finished grid that Claude is passing to the publishing tool.

The full input of a streamed tool call on the Claude API is spread across `input_json_delta` events, each with a `partial_json` string fragment. The handler joins those fragments in a single string and parses it when the block closes, which the `content_block_stop` event signals.

That final parse should be protected against failure. The publishing tool sets `eager_input_streaming` to `true`, which enables fine-grained tool streaming: fragments leave the server unbuffered and unvalidated, so nothing guarantees that the combined string is valid JSON. In Python, the guard means catching `json.JSONDecodeError` around `json.loads`. A grid that fails to parse cannot be handed to the tool.